Graham manages customer service for a software reseller. His staff keep three browser tabs open all day for help articles, customer records and support tickets. A developer showed him an agent from the Claude Agent SDK workshop, and he asks which parts could reach those real systems.

Three of the workshop's mock tools, which currently read static JSON, are among those suggested for swapping first. `search_knowledge_base` can be connected to the Notion API, the Confluence API or an internal wiki search. `lookup_customer` can be connected to Salesforce, HubSpot or your own CRM. `get_ticket` can be connected to Zendesk, Linear or Jira.

For each one, the developer keeps the Python `@tool` name, description and input schema and replaces the function body with a call to the service. The workshop advises swapping one tool and verifying it before moving to the next.